A solutions consultant, Wei, is comparing marketplace connectors for an agency client and needs a complete inventory of one of them, including the tools that are not about creating or querying records and reports. The Productive connector for Claude lists 17 tools in all. Nine are resource and report tools, such as `create_resource` and `query_report`. The other eight are:

```
get_current_person_and_organization
load_skills
perform_action
productive_domain
read_file_from_url
search_organization_data
search_project_data
search_records
```

Wei adds these eight to his comparison sheet beside the nine resource and report tools, which brings the count for the Productive connector to 17.